**R scripts on a Windows workstation**

Priya manages the instruments in a food chemistry lab. Her Windows workstation already has R installed, and she has Claude Science in Claude set up to run code directly on Windows. She wants to know whether her calibration scripts will run and whether a colleague's conda-based tool will too.

When code runs directly on Windows, Claude can run R scripts with the R she has installed, so the calibration scripts are covered. Two things don't work there yet: conda packages and Claude Science's built-in R. Her colleague's conda tool therefore can't be installed in this setup, and R work depends on her own installation.

There is also a security warning to weigh. With code running directly on Windows, malicious code could reach other websites.